**`deploymentOrganizationUuid` and Claude for Government**

`deploymentOrganizationUuid` is a Claude Desktop configuration key that separates local data by organization in other Claude Desktop deployments. It does not apply to Claude for Government, and administrators should leave it out of the configuration profile there. Claude Desktop on Claude for Government ties conversation history to the operating system account in use on the device, with no division by organization or tenant. Someone who is moved to another organization, or who signs in to a second tenant from that same account, finds the same conversations and projects as before.